**`/terminal-setup` and GPU acceleration**

`/terminal-setup`, a Claude Code slash command, was changed in version 2.1.157 (May 29, 2026) to disable GPU acceleration in the integrated terminals of VS Code, Cursor, and Windsurf. The purpose was to prevent text from rendering garbled in those terminals. Version 2.1.162 (June 3, 2026) later renamed Windsurf to Devin Desktop in this command, following the editor's rebrand.

```text
/terminal-setup
```